# Claude Desktop 6.6395.0: continuing a turn at launch

Claude Desktop 6.6395.0 or later can continue an SSH remote session's turn on a Linux host when the app launches after anything other than an ordinary quit by the user, such as a crash or an update. Nobody has to open the session. Among other conditions, all of these must hold: the app confirms that the old Claude Code engine has ended and finds nothing it started still running on the host; the host's launcher didn't start the session; and the turn first stopped under 24 hours ago and has been continued fewer than three times.